First host is the role that the second install holds for added hosts once a Claude Enterprise MCP tunnel changes its certificate option. Hosts moved off the first install are added again from it. Hosts that were removed earlier, whether to stay within three tunnel clients (pods and hosts) or to remove the first install early, use it as their first host too. Add those back only if the second install has passed its tool call test.